**Q: I'd love faster runs from my Claude Opus 5.6 coding agent, but not at the price of dropping our slowest tests. How does Anthropic's speed-up reminder handle that?**

It keeps all the tests and gains time by running work in parallel. The reminder, sent as a system message after a slow command, includes these sentences:

```text
Still run every test and check you normally would, just as often, including the slow ones. Split slow commands, such as test suites, into parts that don't depend on each other and run them at the same time in one tool call. When you write a script to check or measure something, make it finish in about a minute, unless you need a longer run to get a reliable answer.
```

Independent pieces of a suite run together in a single tool call. Scripts that the model writes for checking or measuring get a target of roughly a minute, which yields when reliability needs more time.